# Porting checklist: taking a Claude schema failure handler to another platform or feature

A handler written for plain Messages requests on the Claude API looks for `stop_reason: "schema_enforcement_failed"`. Models later than Claude 5.5 can return that value when structured output, JSON that should follow a supplied schema, doesn't match. The baseline is a 200 response with `stop_details` set to `null` (Python `None`, Ruby `nil`, Java `Optional.empty()`), and streams deliver the stop reason in the `message_delta` event. Four destinations change that baseline.

| Destination | What arrives | What to change |
|---|---|---|
| Amazon Bedrock | A 400 error, or a stream that ends with an error | Move the logic into the error path |
| Message threads | A response that can stay in the thread | Start a new thread without it |
| Batch results | Result type `succeeded` | Check the stop reason, not only the result type |
| OpenAI SDK compatibility | `finish_reason` of `length` | Stop assuming `length` means only the token limit |

- [ ] **Amazon Bedrock, non-streaming.** For JSON outputs, the 400 error says "the response could not be completed to match the schema."
- [ ] **Amazon Bedrock, streaming.** The handler must not depend on an explanation, because the error on a stream might not give the reason.
- [ ] **Message threads, streaming.** If the stream has already sent part of a strict tool call (a call to a tool with `strict: true`), it ends with an `error` event. Handle that event as well as the stop reason.
- [ ] **Batches.** A `succeeded` result can hold output that doesn't match the schema.
- [ ] **OpenAI SDK compatibility.** A schema failure and a response that reached the token limit show the same `finish_reason`.